A WebSocket message size setting below 128 KiB is too small for a forward proxy that inspects MCP tunnel traffic in Claude Enterprise, since binary messages up to that size must be accepted. Holding messages before passing them on also breaks the requirements, because every binary message, ping, and pong has to be forwarded without extra delay. Both rules cover the connections that `tunnel-client` makes to `maple.relay.anthropic.com` and `elm.relay.anthropic.com` when you choose to inspect all connections.